Claude Code's other betas, beyond tool search, can be switched by one setting in Claude Desktop on third-party (3P) deployments. This happens on Foundry, and on Vertex AI, Bedrock or Bedrock Mantle when a base URL is configured. The setting responsible is `toolSearchEnabled`, the boolean key that otherwise decides whether MCP tool definitions load only when Claude needs them. An administrator editing it on such a connection affects tool search and those betas together.